**My cached command list goes stale mid-session. How do I keep it current?**

*New to the TypeScript Agent SDK here. I build a command menu at startup, but skills that Claude Code finds later never show up in it.*

Listen for `SDKCommandsChangedMessage`, identified by `type: "system"` and `subtype: "commands_changed"`. It is emitted when the set of available commands changes during a session, for instance when Claude Code discovers skills as the agent enters a subdirectory. The `commands` array, typed `SlashCommand[]`, is the complete updated list and not a set of additions. Overwrite your cache with it instead of appending.

```typescript
if (message.type === "system" && message.subtype === "commands_changed") {
  cachedCommands = message.commands;
}
```